# Overnight 401 errors at a quarry's reporting service

A quarry operator's Rust service writes shift reports with Claude. Its traffic goes through a gateway behind the company's sign-in. The service fetches one token at startup, and by the night shift the gateway answers with 401 until somebody restarts the process.

The Anthropic Rust SDK (in beta) handles this case with `credentials()` on the client builder, the method for sending your own access tokens. It takes an async function that fetches a token. The client caches the token and refreshes it before it expires or after a 401 response.

```rust
let client = ClientBuilder::from_env()
    .base_url("https://gateway.example.com")
    .credentials(async move || {
        let request = oauth.exchange_client_credentials();
        let token = request.request_async(&http).await?;
        let access_token = AccessToken::new(token.access_token().secret());
        anyhow::Ok(match token.expires_in() {
            Some(lifetime) => access_token.expires_in(lifetime),
            None => access_token,
        })
    })
    .build()?;
```

Here `oauth` is an `oauth2` crate `BasicClient`, and `http` is a `reqwest` client that follows no redirects.